**Do I collect my allow/deny decisions and send them once the stream ends?** Go SDK, Claude Managed Agents. I'm also unsure what the confirmation struct needs.

Send each one from inside the stream loop, at the event that paused. `anthropic.BetaManagedAgentsUserToolConfirmationEventParams` gets two values: `ToolUseID`, which is the paused event's own `current.ID`, and `Result`, which is the allow or deny constant you settled on. Wrap it in the `OfUserToolConfirmation` field of a `BetaManagedAgentsEventParamsUnion`:

```go
// inside for stream.Next(), with current := stream.Current()
// and result set to the ...ResultAllow or ...ResultDeny constant
if _, err := client.Beta.Sessions.Events.Send(ctx, session.ID, anthropic.BetaSessionEventSendParams{
    Events: []anthropic.BetaManagedAgentsEventParamsUnion{{
        OfUserToolConfirmation: &anthropic.BetaManagedAgentsUserToolConfirmationEventParams{
            ToolUseID: current.ID,
            Result:    result,
        },
    }},
}); err != nil {
    panic(err)
}
```

After sending, keep reading the same stream.